**`error.details.error_code` on Get File Metadata**

`error.details.error_code` is the field of the response body that holds a specific error code when the Claude API's beta Get File Metadata endpoint (`GET /v1/files/{file_id}`) returns one. Values such as `cmek_key_disabled` and `organization_on_hold` appear there. The dotted path means that `error_code` is nested inside `details`, which is in turn nested inside `error`.